**Typing a pinned source the way settings write it**

Elliot, a platform engineer, sees that his team's Claude Code add-on catalog is declared in his settings and pinned to a release. It doesn't appear when he runs `/plugin marketplace list`, and his attempt to add it by repository name alone was refused as a mismatch.

The catalog is a marketplace, and the declaration is an `extraKnownMarketplaces` entry. Claude Code accepts the add when the source is typed the way the entry writes it, with the same type and the same value in every field. The entry's `source` object is:

```json
{ "source": "github", "repo": "acme-corp/claude-plugins", "ref": "v1.2.0" }
```

In a Claude Code session, Elliot writes the repository followed by `#` and the `ref`:

```text
/plugin marketplace add acme-corp/claude-plugins#v1.2.0
```